Event data from a Zoom Phone call is stored as snapshots keyed by `callId`, and once the call finishes, those snapshots are reconciled against call history or call element records. That is the approach set out by the partner-built Zoom plugin for Claude, which Anthropic's knowledge-work-plugins GitHub repository hosts. Reconciliation happens after completion. In the seven-stage lifecycle of the plugin's phone skill, this storing and reconciling work is the fifth stage, named Persist.